**Reading a failed join in a Zoom Video SDK web app**

Regenerating the JWT is the advice when a join error mentions "signature". An error containing "Session" means the session was not found, possibly because the host has not started it. The word "password" indicates an invalid password, and "Permission" calls for a check of camera and microphone access. These four readings come from the Session Join Pattern in the Zoom plugin for Claude, which matches them against `error.reason` or `error.message` in a function called `handleJoinError()`.

```javascript
try {
  await client.join(topic, signature, userName, password);
} catch (error) {
  handleJoinError(error);
  throw error;
}
```